Reusing a prompt that had already been cached became an option for Claude API developers on August 14, 2024. Anthropic offered it as a beta feature on that date; use without a beta header came about four months later, on December 17, 2024. This ability to cache prompts and use them again is called prompt caching.